Part III, "Reflect," closes the 4D Framework exercise in Claude Academy's AI Fluency for Builders course. After a first round with AI on a real task, learners look at what they got back. They consider which of the four competencies (Delegation, Description, Discernment, Diligence) felt natural and which caught them off guard, and they note one thing they would do differently on the next pass.